**Our responsive bugs are scattered across many stylesheets. Am I right that Claude Code suits that better than pasting files into a browser chat?**

Yes, that is the case Anthropic's article "Build responsive web layouts" (October 10, 2025) assigns to Claude Code, Anthropic's command-line coding tool. The article calls it a systematic refactoring partner for responsive issues that span multiple stylesheets or affect an entire application.

It draws the contrast with browser-based tools in three ways. Claude Code explores the project's file structure itself. It identifies viewport-specific problems, meaning bugs that appear only at certain screen widths, across multiple files. And the fixes it proposes maintain the project's existing architecture.